**Q: Since they're both called "V2", MCP Inspector V2 runs on TypeScript SDK V2 from day one, right?**

The matching names are misleading here. The Model Context Protocol (MCP) Inspector V2 Working Group plans to adopt MCP TypeScript SDK V2 inside Inspector Core, the shared-code architecture behind the Web, CLI and TUI (terminal UI) Inspectors, but only once that SDK version is available. In the charter adopted on 2026-04-11, the adoption was listed as Blocked, gated by the TypeScript SDK Working Group, with Bob Dickinson as owner. SDK maintenance is outside the Inspector group's scope, so the timing depends on the TypeScript SDK Working Group's delivery schedule.